**Q: When the AI drafts something for my class that misses the mark, should I just say no and ask for another version?**

A bare rejection leaves out the useful part. Claude Academy's AI Fluency for Educators course teaches the Description-Discernment loop, which pairs two parts of its 4D framework to refine teaching materials through meaningful iteration. In this loop you don't simply accept or reject an AI suggestion. You explain why it works, or why it doesn't, for your specific students.

The explanation applies to good suggestions as well as weak ones. In Lesson 4's slide deck exercise, for example, you pick one crucial slide to develop in detail with the AI and explain why certain approaches work better for your students.